**Q: Claude Desktop crashed in the middle of a task on our Linux SSH host, and later the task was running again without me. Is that expected?**

In a third-party deployment, yes. Claude Desktop v6.6395.0 (2026-11-17) added an automatic restart for tasks on Linux SSH hosts. If the app closes in a crash, an update or something similar and Claude Code ends mid-task, the app restarts Claude Code the next time it reaches the host.

Be aware that the task continues in its saved permission mode, with nobody at the computer. If you don't want the restart, quit the app normally, because a normal quit prevents it.